**Q: When a line item moves, what buckets does the finance plugin's financial-statements skill split the change into?**

Seven. Anthropic's financial-statements skill calls this variance decomposition, which means breaking a total variance into its component drivers. The drivers are the volume/quantity effect, the rate/price effect, the mix effect, new/discontinued items, one-time/non-recurring items, the timing effect and the currency effect. New or discontinued items are those present in one period but not the other, and one-time or non-recurring items are those not expected to repeat. The currency effect is the impact of FX (foreign exchange) rate changes on translated results. The skill tells Claude to use these categories when it decomposes each material variance.